A team running a recipe-planning assistant on Claude Managed Agents notices its long-term notes getting messy. One entry says a customer is vegetarian, a later one says she now eats fish, and her dislike of cilantro is recorded four times. This happens because agents write to a memory store, their persistent notes, as they work, and each write is local and incremental. Across many sessions, duplicates, contradictions and stale entries pile up.

Dreams, a research preview feature on the Claude API, address this. A dream reads the existing memory store together with transcripts of past sessions and builds a new, reorganized store. Repeated entries are merged, outdated or contradicted ones are replaced by the latest value, and new insights are surfaced. The team passes the store's ID and a list of session IDs as the dream's inputs.